**Advanced AI Safety Addendum on Google Cloud's Agent Platform**

The Advanced AI Safety Addendum is what an organization accepts first in order to use Claude's Cyber Verification Program (CVP) on Google Cloud's Agent Platform. After accepting it, the organization enables two things: advanced AI capabilities and data sharing. Both are enabled for each model and each location the organization uses. Google publishes the enrollment steps for this process.